**Q: I selected `http/protobuf` in the Claude admin console for our Claude for M365 collector, but the payloads arriving are JSON. Did the setting not save?**

JSON payloads can be the expected result even with that choice. In a Claude Enterprise organization, `otlp_protocol` is a required setting for the OpenTelemetry collector used by the Claude add-ins for Excel, PowerPoint, Word, and Outlook, and it accepts `http/json` or `http/protobuf`. However, unless Anthropic has turned on Protobuf export for your organization, the add-in sends OTLP/JSON with either value.

Make sure your collector accepts OTLP/JSON over HTTP unless you know that Protobuf export is on. The setting is under Organization settings, Data and privacy, Monitoring, Office Agents.